The cost chart looks strangely small. A developer at a chain of fitness studios built a dashboard for the company's seat-based Claude Enterprise plan, and while the adoption panels are full, the spending panel shows less than the finance team expected.

The plan type determines what the Claude Enterprise Analytics API reports about cost. On usage-based Enterprise plans, its cost and usage endpoints give per-user and organization-level token usage and cost over time. On seat-based Enterprise plans, those endpoints reflect usage credits only, so the panel should be labeled as usage credits. Engagement and adoption data carries no such condition and is available on all Enterprise plans, which is why the other panels work. The cost and usage report endpoints are legacy but supported, and new integrations should use the Usage and Cost Analytics API.